Skipped tool calls must not be run by the application. Under Resumable Messages, a beta feature of the Claude API, the term means any call with no result that comes before a `fallback` block in the same `assistant` message, where the `fallback` block marks another model's takeover of a refused turn. An agent loop that executes pending calls should therefore exclude result-less calls positioned ahead of that block.